Leila runs a small catering business and is moving her supplier paperwork tasks from chat into Claude Cowork on her Pro plan. She chats with Claude Sonnet 4.6 and expects it to hold the same amount in Cowork. It holds less. The context window, the token capacity available for a conversation, is smaller for several models in Claude Cowork on paid plans (Pro, Max, Ultra, Team, Enterprise). Claude Opus 4.6, Claude Sonnet 4.6 and Haiku 4.5 each have 200K tokens there, and Claude Haiku 5.5 has 500K tokens. For comparison, Claude Sonnet 4.6 has 500K tokens in chat and Claude Haiku 5.5 has 1M. If 200K is too tight for Leila's Cowork tasks, Claude Haiku 5.5 gives her 500K, and Claude Sonnet 5.5 gives her 1M.